**Questions and answers: Teams messaging through the Microsoft 365 connector**

**What can Claude do in Teams?** Once an organization enables write tools in the Microsoft 365 connector, sending Teams messages becomes available alongside the tools for email, drafts, calendar events, mailbox settings, and OneDrive and SharePoint files. Claude can't change Teams settings, memberships or permissions.

**Which tools and permissions are involved for a work or school account?**

| Tool | Action | Permission |
|---|---|---|
| `teams_send_chat_message` | Send in an existing chat | ChatMessage.Send |
| `teams_send_channel_message` | Post or reply in a channel | ChannelMessage.Send |
| `teams_reply_channel_message` | Reply in a channel thread | ChannelMessage.Send |
| `teams_create_chat` | Start a new chat | Chat.Create |

**Why might a Teams tool be off?** Organizations that used the connector before write tools or the Teams write tools launched have some write tools blocked by default until at least December 9, 2026. The Teams write tools launched in September 2026.

**Does setting the connector's default restriction to No restriction turn it on?** No, not for a Teams write tool that is blocked by default. In organizations that added the connector before the Teams launch, admins set each Teams write tool individually in Organization settings > Connectors within "Microsoft 365". A tool blocked by default turns on right away when set to Always allow.

**What if no admin acts?** On or after December 9, 2026, an unchanged tool will be set to Always ask, unless the whole connector is Blocked. Organizations that have enabled HIPAA aren't part of these changes.

**Are Claude's Teams messages marked?** Not currently, and neither are file or calendar writes. Emails Claude sends do carry an attribution header marking them as agent-initiated. Per-user rate limits apply to writes, sends and recipients.